**Cloud KMS location for a CMEK key**

The Cloud KMS location of a key used for Claude's customer-managed encryption keys (CMEK) is not restricted: any location in Google Cloud KMS is accepted. Two of them, `us-east5` and `us-central1`, give the lowest latency. In gcloud CLI commands the choice is passed as `--location`, for example `--location=us-east5`, and it appears in the key's full resource name after `locations/`.